# Design note: gates before attaching a customer's S3 bucket

Our service runs on Claude Platform with Enterprise Frontier Safeguards (EFS), and some customers will hold their own Amazon S3 bucket. In that model we register the bucket, the customer creates it and any key, and we link a workspace to them afterward. This note lists what must be true before our Python registration script runs.

**Gate 1: eligibility.** The operator is an Organization Admin. The customer is onboarded and Anthropic has approved their user profile. Our organization's EFS access is checked, plus access to customer-managed keys whenever we plan to register the customer's key.

**Gate 2: account team conversation.** During the beta, we speak with our Anthropic account team before attaching a customer's bucket or registering their key. Attaching can influence whether Transcripts and Safety Cases arrive in our organization's buckets, and that includes our own bucket, not just the customer's.

**Gate 3: region.** We send the customer the supported AWS regions and the check for an AWS organization policy blocking Anthropic before they settle on a region. A Google Cloud Storage customer would get the Cloud Storage regions and organization policies to check instead.

With the gates cleared, the script makes this call:

```python
client = anthropic.Anthropic()

storage = client.beta.organization.external_storage.create(
    display_name="Example Co retention",
    user_profile_id="uprof_011CZkZCu8hGbp5mYRQgUmz9",
    provider_config={
        "type": "aws",
        "account_id": "444455556666",
        "bucket_name": "exampleco-claude-retention",
        "region": "us-east-1",
    },
)
```

We log `storage.id` and `storage.status.type` from the result. The script treats `user_profile_id` as mandatory input, since it can only be set at connection time.